Recognizing a state Medicaid agency's provider-manual index in search results is helped by knowing names that commonly show up. For Texas the pattern is `TMHP`, for New York `eMedNY`, for Florida `AHCA` and for California `Medi-Cal`; other common patterns are `AHCCCS`, `TennCare`, `MassHealth`, `DMAS` and `HHSC`. These nine names come from the index-discovery step of `CRAWL.md`, which guides the state policy crawl in the fraud-detection skill of Anthropic's healthcare plugin.